**The run_prompt function**

`run_prompt` is the simplest function in the Python evaluation pipeline of the Claude Academy course "Claude with Amazon Bedrock". It receives one test case, inserts the case's `task` value into the prompt template, and returns what Claude produced. Two of the course's own helper functions do the messaging: `add_user_message` adds the prompt to a `messages` list, and `chat` sends that list to Claude.

```python
def run_prompt(test_case):
    prompt = f"""
Please solve the following task:

{test_case["task"]}
"""
    messages = []
    add_user_message(messages, prompt)
    output = chat(messages)
    return output
```